**How to budget a heavy week of Claude and Claude Code work**

A usage limit in Claude works as a "conversation budget." It decides how many messages you can send to Claude, or how long you can keep working with Claude Code, before you need to wait for a reset. These steps help you estimate how far that budget will go.

1. **Start from your plan.** Allowances differ between subscriptions such as Pro, Max, Ultra and Team, and paid plans come with higher limits. A colleague's experience on another plan may not match yours.

2. **List what drives consumption.** Several factors affect your usage: how long and how complex your conversations are, which features you use, which Claude model you are chatting with, and which effort level you have selected. Two days with the same number of messages can therefore differ in how much of the budget they take.

3. **Review the settings for each task.** Model and effort level are both choices you make, and both feed into usage, so check them before a long piece of work begins.

4. **Account for the weekly limits on paid plans.** These apply across all models, which means that changing models midweek does not move you out from under them.

5. **Check whether Fable is tracked separately.** Some plans have their own weekly limit for Fable in addition to the limits that cover all models. If yours is one of them, plan Fable work against that separate limit as well.